**`ctrl+l` / `cmd+k` in Claude Code fullscreen mode**

`ctrl+l` / `cmd+k` redraw the screen in Claude Code's fullscreen mode as of version 2.1.280, released September 22, 2026. An earlier version, 2.1.260, had changed these keys so that they cleared the transcript view in fullscreen mode. Version 2.1.280 reverted that change and restored redrawing. Running `claude --version` shows which version is installed.